**Q: If I give a smaller Claude model a zoom tool, will it read tricky charts as well as the top model? I'm hoping magnification levels the field.**

On the hardest cases it doesn't. A zoom tool, which crops a region from the full-resolution image and returns it magnified, recovers the pixels, but calling an almost-touching crossing still depends on the model's visual reasoning.

The Claude Cookbook zoom-tool recipe tested a near-tie question about two chart lines roughly 8 pixels apart beside a crossing. That contrast was tuned for claude-fable-5, the strongest chart reader in the recipe's benchmark, which got it right in 40 of 40 runs with the tool. Smaller models missed much more often even with zoom available. In the recorded runs, claude-sonnet-5 called the crossing correctly only once in 10 attempts with the tool.